**First day with Anthropic's Java library. I've added the Maven dependency and want to try Managed Agents, but what object do I actually construct to start making calls?**

Create the default client with the static method `AnthropicOkHttpClient.fromEnv()`. The class sits in the `com.anthropic.client.okhttp` package of the Anthropic Java SDK:

```java
import com.anthropic.client.okhttp.AnthropicOkHttpClient;

var client = AnthropicOkHttpClient.fromEnv();
```

No arguments are passed, because `fromEnv()` finds your credentials in the environment. The resulting `client` is the starting point for the beta Managed Agents calls, such as `client.beta().agents().create(...)` for an agent or `client.beta().sessions().create(...)` for a session.